**We have a Java agent built on the tool runner, and product now wants live output on every turn. What happens to tool execution if we switch, especially when Claude's tool call is malformed?**

The tool runner in the Anthropic Java SDK, the helper that executes your tools for you, can stream. Call `toolRunner.streaming()` and it yields one `StreamResponse` per turn while still running the tools.

Malformed calls fall into two cases that it treats differently:

- A call that `max_tokens` cut off is skipped.
- A call whose input is invalid JSON is run anyway.

Because of the second case, validation belongs inside the tool. Have each tool check its input first, for instance confirming that an order lookup actually received an order number, before it does any work.